**Skipping hand-written tool execution for MCP tools (Python)**

An application with its own Model Context Protocol (MCP) session need not write code to execute each tool call that Claude makes. It converts the listed tools, hands them over with the request, and awaits one final message. Below, `tools_result` comes from `await mcp_client.list_tools()` on an initialized `ClientSession`:

```python
from anthropic.lib.tools.mcp import async_mcp_tool

client = AsyncAnthropic()
tools = [async_mcp_tool(tool, mcp_client) for tool in tools_result.tools]
runner = client.beta.messages.tool_runner(
    model="claude-opus-5-6",
    max_tokens=1024,
    messages=[{"role": "user", "content": "List the open bugs."}],
    tools=tools,
)
print(await runner.until_done())
```

The component doing the execution is the Anthropic SDK's tool runner, found under the beta messages namespace.